**On-call setup: its effect on a channel with no stored reply mode**

An on-call setup in Claude Tag can influence the mode in which a Slack channel begins. If a person attached the channel to it before Claude's first use, and the channel stores no `reply_mode`, the channel can start at `always_awake`. In that mode Claude acts as under `automatic` but doesn't stop reading the channel on its own. The person who attached the channel can pick another mode. The Claude Tag API that exposes this setting is in beta for Claude Enterprise organizations only.